People who open a chat you shared publicly from your personal Claude account will hit a dead link for good once you move into a Team or Enterprise workspace, so get the content to them by some other route first. Legacy artifacts you published from a chat lose their public links in the same permanent way and can't be republished, because those plans don't offer legacy artifact publishing; keep your own copy. Share invites that are still pending are also left out of the migration.